**Keeping Claude Code installations within an approved version range**

To stop people from running a Claude Code build that is too old or too new, an organization can set version bounds through managed settings. When the installed version lies outside the bounds, Claude Code does not launch and points the user toward an approved version instead. The lower bound is named `requiredMinimumVersion` and the upper bound `requiredMaximumVersion`; both arrived in release 2.1.163, dated June 4, 2026.